**How to Ask Claude for a Day-by-Day Trip Plan**

1. **Check web search.** Make sure the Web search setting is on in Claude, since current reviews, opening hours and other travel information come from it. If you are using the new Claude experience, skip this step. No toggle exists there, and Claude runs searches whenever they help.

2. **State the destination and length.** "Create a 5-day trip itinerary for my visit to Lisbon in early June" covers both.

3. **Describe interests precisely.** Go past generic categories such as "food" or "culture" and name the particular experiences, neighborhoods or styles you care about: authentic neighborhood restaurants where locals eat, genuine fado, museums like the Gulbenkian and no generic collections.

4. **Add the details that shape a schedule.** Travel pace, group size and budget all affect scheduling decisions. A traveler who wants to walk 8-10 miles daily instead of using transit should say so.

5. **Request current research and honest timing.** Ask Claude to search the web for up-to-date recommendations, and ask for timing built around actual distances and your movement through the day. One wording: "Research current recommendations and build a realistic 5-day itinerary with actual walking times, meal schedules, and weather considerations."

6. **Set the design standard.** Without direction you get default formatting. A line such as "Make this look like a magazine itinerary" or "Design this like something a high-end travel agency" leads Claude to apply sophisticated typography, a professional color system and a polished layout.